On timelines and known issues in customer updates, the stakeholder-update skill of Anthropic's product-management plugin offers two tips. The writer should be honest about timing but should not overcommit; in the skill's words, "Later this quarter" is better than a date you might miss. Known issues should be mentioned only when two conditions both hold: the issue affects customers, and a plan to resolve it exists.